While setting up his webhook address for a Zoom streaming app, freelance developer Dmitri receives a challenge request and does not know what reply it calls for.

That request is Zoom's `endpoint.url_validation` event. The manual RTMS WebSocket example in the Zoom plugin for Claude (`anthropics/knowledge-work-plugins`) builds its answer from the `plainToken` in the payload. It computes an HMAC-SHA256 of `payload.plainToken`, keyed with the secret token read from `ZOOM_SECRET_TOKEN`, encodes it as hex, and returns JSON with two fields:

```javascript
if (event === 'endpoint.url_validation') {
  const hash = crypto
    .createHmac('sha256', SECRET_TOKEN)
    .update(payload.plainToken)
    .digest('hex');
  return res.json({ 
    plainToken: payload.plainToken, 
    encryptedToken: hash 
  });
}
```

`plainToken` goes back unchanged, and `encryptedToken` holds the hash. Dmitri should note that the key here is the secret token, whereas the example's WebSocket handshakes are signed with the client secret.